A homeowner tells an appliance-repair helper that the dishwasher will not drain, then types, "What should I check first?" The second reply has no dishwasher in it. Looking at the code, the developer finds that each call sends only the newest line.

The Claude API is stateless, meaning one request does not carry over what earlier requests contained. For a multi-turn conversation, the application sends the full history with every request. The exception is when a message thread is used. Otherwise, the fix in the TypeScript SDK (`@anthropic-ai/sdk`) is to keep an array of turns and pass the whole array each time:

```typescript
const history: Anthropic.MessageParam[] = [
  { role: "user", content: "My dishwasher won't drain." },
  { role: "assistant", content: "Is there standing water at the bottom?" },
  { role: "user", content: "Yes. What should I check first?" },
];

const response = await client.messages.create({
  model: "claude-opus-5-6",
  max_tokens: 16000,
  messages: history,
});
```

The array begins with a `user` message, as the API requires.